"Async tools" names the ability of a single Claude Managed Agents session to deal with a slow custom tool and a second request together. Managed Agents is in beta, with the header `managed-agents-2026-04-01`. A custom tool is one whose code the client runs itself, such as a deploy to staging. The client runs that code in the background, sends a message while it runs, and returns the result when it's ready. A user can therefore receive a release note draft before the deploy has ended.